# How Wiz Debugged with Claude Code Without Showing It Customer Files

The Data Security Posture Management (DSPM) team at Wiz, a cloud security platform of over 2,000 employees, reads the contents of customer files across every environment to spot issues such as exposed credentials or sensitive data. When the team put its new Go PDF parser, migrated from the Python library pypdf with Claude Code, into production behind a feature flag, 99% of results matched the original. Fixing the last 1% meant debugging against real customer data, and that sensitive data had to stay on-premises.

Engineer Liron Levin answered with a method that his team calls "polymorphic zero-knowledge debugging." Anthropic's customer story on Wiz describes these steps:

1. Ask Claude Code to generate a diagnostic tool that extracts only structural, non-sensitive information about the problematic file.
2. Run that tool in a secure sandbox environment.
3. Feed the redacted output back to Claude.
4. Repeat the cycle until the bug is identified and fixed.

At Wiz, each file took five to ten iterations, and Claude found and fixed bugs without ever seeing customer data. The team cleared 20 to 30 distinct issues with the method. The story does not say which Claude model version was used.

Wiz applies Claude Code to debugging in other ways too. The team built custom MCP connectors for its monitoring systems, which let Claude Code help detect and debug issues in production and test environments. At the time of the story, it was also building a Claude-powered agent that monitors production code, detects bugs and anomalies, and surfaces issues before they escalate.